**The 1-hour deletion limit**

At most 1 hour after last use: that is the deadline by which Claude Platform deletes a conversation, system prompt, and tools held between Messages API turns. An agent should therefore keep its own full conversation. If the API can no longer continue, it returns a 404 with code `thread_not_found`, and the client sends everything in a new create request. The deadline applies to message threads, the beta feature behind the `thread` parameter.